# Worked example: one rule, two workspaces

An administrator wants one workload identity federation rule enabled in two workspaces of the organization: the default workspace and a second one. The tool is the Claude API's beta Add Federation Rule Workspace endpoint, called with an `org:admin` OAuth access token.

The body names a single workspace, so the administrator sends two requests to `POST /v1/organizations/federation_rules/{federation_rule_id}/workspaces`. The string path parameter `federation_rule_id` is the same rule ID both times. The string body parameter `workspace_id` changes, carrying each workspace's tagged ID in this form:

```json
{"workspace_id": "wrkspc_01AbCdEfGhJkLmNpQrStUvWx"}
```

Each call returns 200 with a `BetaFederationRuleWorkspace` object. With placeholder values, the response looks like this:

```json
{
  "created_at": "2024-10-30T23:58:27.427722Z",
  "created_by_actor_id": "created_by_actor_id",
  "federation_rule_id": "federation_rule_id",
  "type": "federation_rule_workspace",
  "workspace_id": "workspace_id",
  "workspace_name": "workspace_name"
}
```

None of these six fields describes the membership of the rule's target service account, and the endpoint does not check membership when it enables the rule. The two workspaces diverge at token exchange. In the default workspace, the target service account counts as a member implicitly, so the membership condition is met. Suppose the account is not a member of the second workspace. The 200 response there is still valid, but exchanges into that workspace are rejected as long as the account is not a member.